**`assessment` is absent when `status` is `errored`**

`assessment` is missing from a plugin version's `content_scan` object in the Plugins API whenever `status` is `errored`. In that state, `reason` explains why the scan errored. It does not describe a concern found in the files, which is what `reason` gives on a scan that is `completed` with `fail`. Because the field serves both purposes, read `status` first and interpret `reason` afterward.